A junior copywriter has been asked to script a three-part editorial ad for a watch brand and doesn't know what each part should do. The QuickDesign skill says that editorial commercials work because of "a planned beat progression" and defines three beats.

- **Open** (segment 1): the subject is doing something specific that hooks attention, with posture, gaze or action that establishes the world.
- **Reveal** (segment 2): the punchline beat. The visual changes meaningfully through a movement, a turn, a prop shift or something new in frame. The skill insists that "Segment 2 must EARN its existence with a beat change."
- **Close** (segment 3): the resolution or payoff. It brings the open back, lands the call to action and leaves the viewer with the brand mark.

The copywriter plans these beats before writing prompts, then writes each segment's action line to advance its beat.